A news publisher is retiring its article-summarizing tool. The developer handling the shutdown plans to delete the CloudFormation stack and assumes the stored data will vanish with it.

Deleting an Enterprise Frontier Safeguards (EFS) storage stack does end Anthropic's access to the S3 bucket, but it leaves a good deal behind. The bucket remains, along with its bucket policy, its lifecycle rules and the KMS key; the template marks the bucket, policy and key with `DeletionPolicy: RetainExceptOnCreate`. Retained data persists until the publisher removes it.

The order is to read "Stop using your bucket" in Anthropic's EFS documentation first, then delete the stack. Emptying the bucket is a separate job. The policy statement `NobodyHardDeletesSlabVersions` blocks any request to permanently delete versions under `slab/` and `safeguards-data/slab/`, so it has to be removed before the bucket can be emptied.